A customer who wants to call the Claude API by way of a Google Cloud project, with Anthropic running the API, has an offering built for that arrangement. The Google Cloud project is the route in, and Anthropic is the operator of the service behind it. This combination goes by the name Claude Models on Google Cloud (Anthropic managed).